Adaeze, a solo founder, wants an agent that sorts incoming support tickets, and she has no wish to run the repeating cycle of model calls on her own servers. She asks Claude Code for help writing it.

The `/claude-api` skill fits this job. Claude Code 2.1.326, released November 16, 2026, changed that skill to build agents on Managed Agents by default, unless you want to host the agent loop yourself. Adaeze can start with:

```text
/claude-api
```

She then describes the ticket-sorting agent, and the default already matches her preference. A developer with the opposite goal, one who wants the agent loop running on infrastructure they operate, falls under the exception and should say plainly that they want to host the loop themselves, so that the skill does not follow its Managed Agents default.